**Working out whose identity Claude used in Slack**

To tell whose identity Claude acted under in Slack, start with where the request was made. A channel or group DM points to Claude's service identity, and a one-to-one direct message points to the person. Then check two reversals. Did the requester's own connectors handle their request in a shared conversation? That part carries their name and permissions. Did the private message come from someone with no connected Claude account? Then Claude ran as itself. These rules make up the identity model of Claude Tag, Claude's Slack presence for Team and Enterprise plans.